Access Transparency records on Claude Platform currently don't exist for safety data in a bucket. For a platform that offers Enterprise Frontier Safeguards (EFS), the consequence is that its customers' Sealed Safety Data has no such record. The platform's Compliance API Activity Feed, where Access Transparency records are delivered, therefore won't contain one for that data.